A data engineer tries one of the AWS-specific agent commands in her terminal without saying where in AWS it should go. She also wonders where her plain message requests will land once she fixes that.

Both answers date from version 2.15.0 of the Anthropic CLI (`ant`), released 2026-12-01. As introduced there, the beta `ant beta:bedrock:*` commands required an Amazon Bedrock region, given with `--bedrock-region` or `ANTHROPIC_BEDROCK_REGION`. The region reached beyond those commands: with it in use, `ant messages create` went to Amazon Bedrock too.

For requests that need to go to a different address, the release added `--bedrock-base-url` (environment variable `ANTHROPIC_BEDROCK_BASE_URL`), which sent requests to another URL. Settings such as `ANTHROPIC_API_KEY` or a profile named with `--profile` took precedence over the region.